**Decision Guide: Does Minutes Conversation Memory Fit?**

Minutes Conversation Memory is listed as a plugin in the Claude marketplace on claude.com. The listing presents it as a private, owned conversation-memory layer for AI: meetings, voice memos and dictation are recorded, transcribed and searched on the user's own machine, and any connected AI can then recall them. Four considerations help in weighing it, each answered by the listing's own claims.

**If the question is where recordings are held.** The listing contrasts Minutes with cloud memory tools. Should such a tool be acquired or subpoenaed, recordings kept in Minutes "aren't theirs to hand over."

**If the question is whether the archive will last.** Output is plain markdown, so the listing argues that there is no vendor to outlive. Its example is the search command `grep`, which it says will still work on the corpus ten years from now.

**If the plan includes a cloud AI.** Audio is never uploaded, according to the listing, but text is a conditional case. It leaves the device when, and only when, the user explicitly sends policy-authorized context to a connected cloud agent or summarizer. Someone who sends a meeting's text to a cloud summarizer has moved that text off the machine.

**If transcripts get edited by hand.** The AI pass can be run again on edited meetings and memos. Three safeguards apply to a re-run: preview-first output, backup-on-apply writes and edit-preserving merges.